**Update Bundle Plugins with curl**

Update Bundle Plugins, the beta Claude API method that replaces a Claude Tag Bundle's Plugins, can be called from curl as follows. The example sends the `anthropic-version` and `anthropic-beta` headers, authenticates with a Bearer token, and sets the Bundle named by `$BUNDLE_ID` to hold one Plugin.

```bash
curl https://api.anthropic.com/v1/organizations/claude_tag/bundles/$BUNDLE_ID/plugins \
    -H 'Content-Type: application/json' \
    -H 'anthropic-version: 2026-10-21' \
    -H 'anthropic-beta: experimental-claude-tag-2026-10-21' \
    -H "Authorization: Bearer $ANTHROPIC_API_KEY" \
    -d '{
          "plugin_ids": [
            "plugin_01JyHfbRkZvD1gW7oTqXc3Ne"
          ]
        }'
```